Suppose counsel discover an error in an older entry of a matter's event log, `history.md`, while using the Litigation Counsel Plugin (`litigation-legal` in the anthropics/claude-for-legal repository). The intended fix leaves the old entry untouched and adds a fresh entry pointing back to it with the corrected information. This practice treats the trail showing that a correction was made as equal in importance to the fix. It is laid down in the plugin's `matters/_README.md`.